The NightVision plugin from the Claude plugin marketplace has two setup steps: install the NightVision CLI (command-line interface) and authenticate with an API token. Once that is done, a user can try prompts such as "Triage the results from my latest NightVision scan", "Extract an OpenAPI spec from this codebase" or "Add NightVision scanning to my GitHub Actions pipeline".